A marketing coordinator has scheduled a sale on camp stoves and worries the inventory agent will order as if it were a normal month. The `forecasting` skill in StockPilot, workshop W5 of Code with Claude 2026, calls promos the most common cause of under-ordering. When `promo_next_month=1` or the task mentions a promo, it says not to rely on the rolling mean alone, because that reflects pre-promo demand. Instead, the forecast should look for a historical analog, meaning a comparable promo on the same SKU in the last 12 months, and use that uplift. If no such promo exists, the forecaster subagent should report a confidence well under 0.6 and set:

```
flags: ["promo_uplift_uncertain"]
```